The Claude Code analytics dashboard for Claude for Teams and Claude for Enterprise shows three charts once contribution metrics (public beta) are enabled. "Total PRs per user" plots PRs merged per day divided by daily active users. "PRs with Claude Code" compares each day's merged PRs with Claude Code to "All PRs". "Leaderboard" lists the top 10 users by "All PRs" count, along with the percentage of each user's PRs made with Claude Code.